**Q: Checking my understanding before I set up Claude Tag: I configure access once for the workspace, and the channels pick it up automatically unless I change them?**

That's correct. In Claude Tag's agent identity model, admins define an identity at the workspace level. The identity is the baseline set of connections and skills that Claude holds everywhere, and every channel inherits it by default. Where it makes sense, an admin can then override that baseline for an individual channel. Anthropic's examples include granting the engineering channel access to GitHub and the data warehouse, and confining a CRM connection to a single private channel.